**We route traffic between Claude Haiku 4.5 and Claude Opus 4.5 and want both to treat past thinking alike. What's the feature called?**

Thinking block clearing. The two models start from opposite defaults on the Claude API: with Claude Haiku 4.5, thinking blocks from previous assistant turns are stripped automatically, and with Claude Opus 4.5 they are kept.

Thinking block clearing overrides the default in either direction. You can remove previous thinking on Claude Opus 4.5 or retain it on Claude Haiku 4.5, whichever behavior you standardize on. When choosing, note that on models that keep earlier thinking, those blocks count toward the context window and are billed as input tokens in later requests.